**Q: A teammate wants to add several paragraphs of background to our Claude API prompt, and I'm blocking it on cost grounds. Am I right to?**

Probably not on length alone, provided the text is cached. In measurements on representative benchmark evals, longer but inert prompt text, meaning text that triggers no action, was nearly free when cached. Cost scaled with the extra actions a prompt set off. Check two things before deciding. First, confirm that prompt caching is healthy: breakpoints are set, the cached prefix has no dynamic content, and `cache_read_input_tokens` is nonzero in responses. Without caching, the "nearly free" finding does not apply. Second, read the new paragraphs for anything that would cause additional tool rounds. Then measure on your own eval.